The owner of a coffee subscription company wants to type one sentence and get a chart back. Her developer already runs a remote server that can draw charts and would rather not write a client to talk to it.

The MCP connector (beta) lets the Messages API call a remote Model Context Protocol (MCP) server directly. In the Python SDK, `mcp_servers` defines the server, an `mcp_toolset` entry exposes its tools, and `mcp-client-2026-11-21`, sent as the only MCP beta header, turns on images:

```python
import anthropic

client = anthropic.Anthropic()

response = client.beta.messages.create(
    model="claude-opus-5-6",
    max_tokens=4096,
    messages=[{"role": "user", "content": "Chart our revenue by quarter."}],
    mcp_servers=[
        {
            "type": "url",
            "url": "https://example-server.modelcontextprotocol.io/sse",
            "name": "example-mcp",
            "authorization_token": "YOUR_TOKEN",
        }
    ],
    tools=[{"type": "mcp_toolset", "mcp_server_name": "example-mcp"}],
    betas=["mcp-client-2026-11-21"],
)
```

Swap in the real URL and token. The response includes the chart unless the API leaves it out. Images reach Claude before any code can inspect them, so the server must be a trusted one.